**I assumed I could switch off every cookie on Anthropic's websites. Can I?**

Not all of them. One category, called Necessary cookies, cannot be refused. Anthropic uses these to deliver the basic functionality of its Services, which covers things like authentication, security and site preferences. Your cookie opt-out preference is itself one of those site preferences, so it falls under the necessary category too. Anthropic's other two categories, Analytics cookies and Marketing cookies, are different: they are not required to deliver the Services, and Anthropic offers controls over how and when your personal data is shared or used.